`MemoryTool20250818` is the class for the memory tool in the Claude API Java SDK. It lives in `com.anthropic.models.messages`, the package of non-beta request and response types, and the request that carries it is sent with `client.messages()`. The tool is built with no setter calls and passed to `.addTool`:

```java
.addTool(MemoryTool20250818.builder().build())
```